Olu had spent weeks wording the guidance that Claude uses in his open-source library, and he was wary of any tool that might rewrite it without asking. He wanted help improving the notes, provided he could see each edit first and refuse it.

The CLAUDE.md Management plugin works on those terms. It shows proposed changes as diffs, which display what would be added or altered, and it applies them only with the user's approval. The plugin proposes changes through two tools. The `claude-md-improver` skill proposes targeted additions after auditing CLAUDE.md files, the files that hold project memory, and the `/revise-claude-md` command suggests updates to a `CLAUDE.md` or `.claude.local.md` file after a session. Olu can read a diff and withhold approval, and in that case the plugin doesn't apply the change.